Hundreds of device commands sit behind a smart-building agent, so Claude (`claude-sonnet-5`) first calls a home-made `find_commands` tool that returns pointers to the relevant tools. The lookup is sluggish, and the developer is tempted to reply "still looking" and deliver the matches afterwards, as she already does for slow heating diagnostics.

The diagnostics use async tools on the Claude Messages API (Claude Opus 4.8 and newer): a first `tool_result` with `status: "running"`, then a final result that ends the call. Her lookup is custom tool search, whose result has `tool_reference` blocks, and a call with such a result can't be async. The application lets `find_commands` finish and then answers the call with one final result, a `tool_result` without `status: "running"`, that has only the `tool_reference` blocks. The diagnostic tools, being custom tools that the request defines, can stay async.